**Q: One-to-one DMs to Claude Tag in Slack don't work for a colleague. What should I check?**

Assuming Claude Tag is enabled for your organization, four conditions decide this, and all four must hold:

1. `Allow direct messages` is on, on the Claude Tag page.
2. Your colleague has connected a Claude account. Otherwise, in a workspace where Claude Tag is on, they must be a full workspace member (not a Slack guest) who is still within the limited time your organization pays for.
3. The `Who can tag Claude` setting includes them. That setting applies to DMs as well as channels.
4. On Slack Enterprise Grid only, their home workspace is paired with your Claude organization.

A single failed condition is enough to block the DM, so check each one.